Parsing an error message will not separate "no such model" from "not available to us" on the Claude API. Both situations yield the same HTTP 404, a `not_found_error` with a message beginning `model: <id>`. A more useful step is to ask which models the organization is able to use and then choose from that set. The call that answers this is `GET /v1/models`.